**Q: We run on Claude Platform on AWS with AWS credentials. How do I fetch a skill version's zip archive there?**

Sign the request with AWS SigV4 and send it to the regional host. This curl call reaches the beta Download Skill Version Content endpoint on Claude Platform on AWS:

```bash
curl https://aws-external-anthropic.$AWS_REGION.api.aws/v1/skills/$SKILL_ID/versions/$VERSION/content \
    -H 'anthropic-version: 2026-10-21' \
    --aws-sigv4 "aws:amz:$AWS_REGION:aws-external-anthropic" \
    --user "$AWS_ACCESS_KEY_ID:$AWS_SECRET_ACCESS_KEY" \
    -H "x-amz-security-token: $AWS_SESSION_TOKEN" \
    -H "anthropic-workspace-id: $ANTHROPIC_AWS_WORKSPACE_ID"
```

The region appears twice, in the hostname and in the `--aws-sigv4` string. Your access key and secret go to `--user`, the session token goes in `x-amz-security-token`, and the workspace is named in `anthropic-workspace-id`. `SKILL_ID` and `VERSION` pick the skill and the version ID whose content is returned as a zip.